Successful calls from a farm-sensor summary job come out neatly shaped, and its author wants failures handled as tidily. So far he wraps the Anthropic CLI (`ant`) in a shell function that catches the error text and reformats it by hand.

`ant` has a separate pair of global flags for error responses. `--format-error` works like `--format` and chooses how the error is printed. `--transform-error` works like `--transform` and applies a GJSON path (an expression that selects part of the JSON) to the error.

```sh
ant messages create --model claude-opus-5-6 --max-tokens 1024 \
  --message '{role: user, content: "Hello"}' \
  --format json --format-error yaml
```

Here a success prints as JSON and a failure as YAML. Adding `--transform-error` with a path narrows the failure to the part he wants. On `ant` 2.7.0 or later, `-r` prints a string picked that way without quotes.